**Questions developers ask about Claude task budgets**

A task budget tells Claude how many tokens it has for an entire agentic loop, meaning the series of requests in which it thinks, calls tools, reads tool results and writes output. The feature is in beta on the Messages API, and the value goes in `output_config.task_budget`. These answers apply to supported models, including Claude Opus 5.6, Claude Sonnet 5.6 and Claude Haiku 5.5.

*Will the API stop Claude when the budget reaches zero?*

No. The budget is a soft hint that the model paces itself against. Claude Opus 5.6 or another supported model might occasionally run past it when interrupting the current action would be more disruptive than finishing it. The limit that is enforced on output tokens is `max_tokens`. A response that reaches it is truncated and returns `stop_reason: "max_tokens"`.

*Does `max_tokens` have to be smaller than the budget, or larger?*

Neither ordering is required, because the two numbers measure different things. `max_tokens` is a hard cap on the tokens generated in one request. `task_budget` is an advisory cap that covers the whole loop, however many requests it takes. A request can pair `max_tokens` of 128000 with a budget `total` of 64000.

*How low can the budget go?*

`task_budget.total` must be at least 20,000 tokens, and that floor is the same for every supported model. A smaller number returns a 400 error. In Java and PHP the field is `taskBudget.total`, and in C# and Go it is `TaskBudget.Total`.

*Can I set one in Claude Code or Cowork?*

No, neither product offers task budgets.

*What about Claude Managed Agents?*

Task budgets aren't available there either. Spend in Managed Agents is capped with session budgets.